**The life cycle of an async tool call as a state table (Claude Messages API)**

A call to a custom tool is either open or ended, and `tool_result` blocks are what move it between those states. Async tools on the Claude Messages API use this to let an application answer a slow call at once and deliver the outcome later. They need no beta header of their own and work on Claude Opus 4.8 and newer models. On an older model, a request with the wait tool, a running result or a late result returns a 400 error.

Two properties describe each result. Timing: the *first result* sits in the `user` message directly after the call, and any subsequent result for that call is a *late result*. Effect: a *running result* carries `status: "running"` and leaves the call open, while every other `tool_result` block is a *final result* and ends it.

| Incoming result | Has `status: "running"` | What happens to the call |
| --- | --- | --- |
| First | Yes | It becomes an async call and is running |
| First | No | It ends right there and is never async |
| Late | Yes | It stays running; the block is a progress update |
| Late | No | It ends |

The first row is the only way in: a call counts as async when its first result is a running one. The third row can be used to report how the work is going without closing anything. The last row is the way out, and it takes effect once the final result is in `messages`.

No closing flag exists to set. This plain block is enough to end call `toolu_01`:

```json
{ "type": "tool_result", "tool_use_id": "toolu_01", "content": "227 passed, 1 failed: test_login" }
```